**Same Claude model, second platform: copy the preserved-thinking config over?** *We're adding another deployment of our Claude Fable 5.2 service and I'd like to reuse everything.*

Check first. The opt-in controls for preserved thinking, the mechanism that ties each thinking block to the conversation and model that produced it, have per-platform availability. An identical model name doesn't settle the question, so confirm the controls for the platform the new deployment will use.

Defaults are no safer to carry across, because they differ by model and by surface, and leaving the field unset can mean the check is recorded but not applied. Where the controls are available, set `"error"` or `"drop_block"` explicitly. A migration report lists platform, model and enforcement status among its opening assumptions, so state them for the new deployment too.